**We're keeping our client-side truncation and have no compaction beta. How do we handle the leftover thinking blocks responsibly?**

Without `compact-2026-09-04`, thinking in the turns you retain can't pass the Claude API's check that the earlier conversation is unchanged. Two approaches are equivalent in effect. You can send `drop_block`, the `prefix_mismatch_behavior` mode that drops such blocks instead of returning an error, from the compaction onward. Or you can strip the retained turns' thinking yourself, provided the strip is deterministic and recorded.

Never strip thinking in the middle of a tool round. Since either route gives up that reasoning, measure the effect on your product, make the choice deliberately and write the decision down.